`margins`, `tableHeader` and `verticalAlign` are three table options in the `docx` JavaScript library, each set at a different level. `margins` on the `Table` sets cell margins once for all cells. `tableHeader: true` on a `TableRow` marks it as the header row. `verticalAlign: VerticalAlign.CENTER` on a `TableCell` centers its content vertically. The `docx-js.md` tutorial in the resume-generator demo of anthropics/claude-agent-sdk-demos uses all three:

```javascript
new Table({
  columnWidths: [4680, 4680],
  margins: { top: 100, bottom: 100, left: 180, right: 180 },
  rows: [new TableRow({
    tableHeader: true,
    children: [
      new TableCell({ width: { size: 4680, type: WidthType.DXA },
        verticalAlign: VerticalAlign.CENTER,
        children: [new Paragraph({ children: [new TextRun("Header")] })] }),
      new TableCell({ width: { size: 4680, type: WidthType.DXA },
        children: [new Paragraph({ children: [new TextRun("Bullet Points")] })] })
    ]
  })]
})
```